In a hotel group's codebase, one constant holds the beta header for every older model that operates the desktop housekeeping board. A developer is adding Claude Haiku 4.5 for simple room-status updates and is about to reuse that constant.

The constant has to become a lookup. The computer use tool, Claude's screenshot, mouse and keyboard feature, has two beta headers:

| Model | Header |
| --- | --- |
| Claude Haiku 4.5 | `computer-use-2025-01-24` |
| Claude Opus 4.7, Opus 4.6, Opus 4.5, Sonnet 4.6 | `computer-use-2025-11-24` |

Haiku 4.5 pairs its header with the `computer_20250124` tool version, and the header goes on every request. Platform choice does not change its status. Computer use with Haiku 4.5 is in beta on the Claude API, both Google Cloud offerings, both Microsoft Foundry offerings, both Amazon Bedrock offerings and Claude Platform on AWS.